Catching price drift, keeping a catalog current, and drafting promotions are examples of work that used to take a few operators and that, Anthropic says, a single merchant agent now covers. On the shopper side, Anthropic says a consumer agent lets people find, compare, and decide within the company's own app. Checkout then happens with no visit to a marketplace or third-party assistant, which leaves customer relationships with the company. Both claims appear on the Claude for commerce page at claude.com.